**If I explicitly tell the agent to do something risky, will `auto` take my word for it?**

Sometimes, but not always. Under the `auto` permission policy in Claude Managed Agents (beta), the server evaluates each tool call before it runs, and one input is your intent: what you have asked for. Whatever you post in `user.message` events counts as that intent, and it can tip the server toward allowing a call that it would have denied otherwise.

There is a ceiling, though. Certain calls are evaluated as high-risk regardless of who requests them, so a `user.message` asking for one doesn't unlock it. Treat an explicit request as something the server weighs, not as a guarantee that the call will run.